**What goes in the body of a token count request**

A freelance developer, Adaeze, is writing a function that reports how large a cooking assistant's request is before it goes out. She needs to know which fields to copy from her request object.

The Claude API's `POST /v1/messages/count_tokens` endpoint counts the tokens in a Message without creating it. Its body takes `messages`, an array of MessageParam objects holding the conversation, and `model`. Seven more parameters are optional:

- `cache_control`: marks the last cacheable block in the request
- `output_config`: output options such as the output format
- `speed`: the inference speed mode
- `system`: the system prompt
- `thinking`: configuration for Claude's thinking
- `tool_choice`: how the model should use the provided tools
- `tools`: definitions of tools the model may use

Her first test body adds just one optional field:

```json
{
  "model": "claude-opus-5-5",
  "system": "You are a cooking assistant.",
  "messages": [{"role": "user", "content": "How long do lentils take?"}]
}
```